Combining thinking summaries with streamed token estimates works on only two models in the Claude API: Claude Opus 5.6 and Claude Sonnet 5.6, which provide estimates under every `display` value. A request to another model with `display: "summarized"` gets no estimates, while the remaining values, such as `"omitted"`, do produce them. The estimates are the `estimated_tokens` field of `thinking_delta` events, in beta behind the `thinking-token-count-2026-05-13` header.